**My history has two user messages in a row. Claude's thinking-block error points at a position that seems off by one. Is that a bug?**

No, that comes from how the Claude API's "bound to a different conversation" 400 counts. It folds a consecutive same-role message, or a `role: "system"` message, into the message before it, so the number in a prefix like `messages.1.content.0` can be lower than the index in your `messages` array. The `path` of an `input_transformations` entry, which reports blocks dropped under `prefix_mismatch_behavior: "drop_block"` with the `thinking-binding-controls-2026-08-01` beta header, works differently and counts every message on its own. If you're removing thinking by hand from such a history, don't trust the error's position; remove every `thinking` and `redacted_thinking` block.